Two developers at a travel-booking startup are about to write their own retry loop so that a request Claude declines gets passed to another model. One asks whether the platform already offers this.

Claude Platform documents two ways of falling back after a refusal, where falling back means that another model takes over the refused request. Server-side fallback uses the `fallbacks` field in the request. Client-side fallback uses middleware in the SDKs. To evaluate the first, they read "Server-side fallback requests" for the rules of the field and "Server-side fallback responses" for what comes back. To evaluate the second, they read the "Client-side fallback reference", which gives the middleware's names and options in each SDK, its retry rules, and its differences by language.